**Q: I set `GSSAPIDelegateCredentials yes`, yet my Kerberos ticket isn't on the remote host in a Claude Desktop session. Bug?**

That's intended. With either SSH client, OpenSSH or built-in, Claude Desktop leaves `GSSAPIDelegateCredentials` off on the connection that carries the SSH remote session, so your ticket isn't passed to the host over it even when the entry says `yes`. GSSAPI authentication itself still applies with the OpenSSH client. A jump host is a different case: a `ProxyJump` host is reached by a separate `ssh`, and that process follows the jump host's own entry. Also, before Claude Desktop 4.16336.0, the session's terminal applies the entry's Kerberos delegation setting whenever it runs its own `ssh`.